# Design note: MCP tunnel setup repairs under Argo CD and `kubectl apply`

This note records how a runbook for a Claude Enterprise MCP tunnel should handle setup reruns when the install is managed by Argo CD or by `kubectl apply`, including Kustomize. For research preview tunnels, it holds only on release 3.0.0 or later.

**Trigger.** Schedule nothing. Setup is rerun, or a certificate authority (CA) revoked, only when a step or fix calls for it. The tunnel's page is opened by an Owner or Primary Owner through **Organization settings > Tunnels** in claude.ai (https://claude.ai/admin-settings/tunnels).

**Which instructions to follow.** Both tools fall back to the Helm instructions wherever they have none of their own. Those instructions assume `values.yaml` and the name `mcp-tunnel` unless a step says otherwise. An install with another name puts that name in every step and command, including those in linked procedures.

**Argo CD.** This tool has its own rerun sequence:

1. Set `setup.skip: false`.
2. Start a full sync. After a failed sync, start it as the fix for an Argo CD sync that fails at setup directs.
3. If the install uses your own CA, set `setup.skip` back to `true`.

The runbook must preserve the `mcp-tunnel` Secret during this sequence. A CA already on the tunnel can be stored in it, and setup keeps that CA. The same rule covers that Secret on Helm and the `data/` directory on Docker Compose.

**`kubectl apply`.** This method requires the certificate option in which you supply your own server certificate. Setup doesn't run under that option, so a `kubectl apply` runbook has no setup rerun to describe.